**Why does `let zoomSdk = null;` break my Zoom App when I load the SDK from the CDN?**

The Zoom Apps SDK's CDN script already defines `window.zoomSdk` as a global, so declaring `let zoomSdk` again is a redeclaration, and Zoom's embedded browser throws a SyntaxError. The zoom-apps-sdk skill in the partner-built Zoom plugin, kept in Anthropic's knowledge-work-plugins repository, flags this as critical and recommends picking another variable name:

```javascript
// WRONG - causes SyntaxError in Zoom's embedded browser
let zoomSdk = null;
zoomSdk = window.zoomSdk;

// CORRECT - use different variable name
let sdk = window.zoomSdk;
```

Only CDN users hit this conflict. With NPM, `import zoomSdk from '@zoom/appssdk';` creates a variable scoped to the module, so the name `zoomSdk` is safe there.